The `redirect_uri` in the Model Context Protocol (MCP) 2026-07-28 specification's non-normative third-party authorization example is the MCP server's address to which the browser returns during a flow started by URL mode elicitation. After the user consents to scoped access for the MCP server, the third-party authorization server redirects the browser there. The MCP server confirms that the `redirect_uri` belongs to it, exchanges the authorization code for OAuth tokens with the third-party authorization server, and binds the granted tokens to the MCP user identity.